Code w/ Claude 2026 Tokyo organized its sessions into three tracks on the agenda: the Founder stage, the Builder stage and workshops. Alongside those scheduled sessions, demos and office hours ran all day. The two worked differently. Attendees could drop by for a demo between sessions, but office hours required signing up in advance.